An online course company keeps separate Claude Console workspaces for its live quiz generator, staging and experiments. The monitoring lead wants traces from everything but the experiments workspace, and has to decide how much each trace should carry.

Two settings on a Claude API OpenTelemetry destination, the configuration that sends spans (records of model requests and tool uses) to an observability platform, handle these choices.

**Workspaces** determines whose spans the destination receives. It offers **All**, **Selected** and **All except**. The lead picks **All except** and excludes experiments; a destination meant for the live quiz generator alone would use **Selected**.

**Span content**, found in the **Traces** section, has two values: **Metadata only** and **Full content**. Choosing **Full content** also makes the optional **Maximum content size in MB** setting available under **Advanced**. Setting or changing these requires the admin role.